In a recipe planning app, Claude asks for pantry contents and store prices in the same reply. The developer sends each answer back in its own message as soon as it finishes, assuming that arrival order tells Claude which answer is which.

Parallel tool use in the Claude API expects a different shape. Each `tool_use` block, a request to run one tool, gets exactly one `tool_result` block. All the results travel together in the single next user message, and each names its call through `tool_use_id`. This holds whether the app ran the calls concurrently, sequentially, or in a mix.

The app should wait for both lookups and then send one message:

```json
{
  "role": "user",
  "content": [
    {"type": "tool_result", "tool_use_id": "toolu_01", "content": "Pantry: rice, eggs"},
    {"type": "tool_result", "tool_use_id": "toolu_02", "content": "Tomatoes: in stock"}
  ]
}
```

Returning results in a single user message helps keep parallelism working.